To learn whether the local user's audio connection is healthy, a Zoom Meeting SDK for Windows app queries each direction separately: `true` for the audio going out and `false` for the audio coming in. This check has a condition, namely that at least 2 users are actively sending audio. The answer is one of the `ConnectionQuality` levels. In the Zoom plugin's Service Quality Monitoring example, the call that does this is `meetingService->GetAudioConnQuality`.

```cpp
ConnectionQuality sentQuality = meetingService->GetAudioConnQuality(true);
std::cout << "Sent audio quality: " << sentQuality << std::endl;
```